**Does Claude Code treat every non-zero exit code as a failure?**

*`git diff` and `grep` can return 1 without anything going wrong. Do they get the smaller failure output limit?*

Not necessarily. Claude Code applies one output limit to valid Bash results (roughly 30,000 characters inline by default, then a saved file) and another to failures (roughly 10,000 characters, then an excerpt). Exit code 0 is valid. In the Bash tool, exit code 1 can count as valid for these commands only:

- `grep`, `rg`, `egrep`, `fgrep`, and `git grep`
- `find`
- `diff` and `git diff`
- `test` and `[`

Exit code 1 from any other command doesn't qualify as valid.